A typo fixed in a path pattern leaves no visible difference between the Activity Feed's older and newer records of a Claude Tag domain entry. The same goes for a reworded path prefix on a Bundle credential. Those records are the proxy rule events `ccr_agent_proxy_rule_created` and `ccr_agent_proxy_rule_updated`, and they never hold path text. What the path says now comes from reading the domain entry or reading the credential itself. For a read-only credential, look in claude.ai, the only place that shows its paths. Only Claude Enterprise organizations have the Claude Tag API, which is a beta feature.